A solo advisor has years of client notes stored in Wealthbox, the CRM her practice runs on. She would like AI help with emails and meeting prep, but she does not want that work to drift away from her client records.

A quote about Wealthbox in Anthropic's announcement of Claude for Financial Advisors, originally published September 14, 2026, describes how the integration handles this. It said advisors have spent years building deep client context in Wealthbox and can bring that context straight into Claude for work such as preparing for meetings, handling follow-up and drafting communications, "while everything stays connected to the CRM their practice runs on."

She would select Wealthbox during the advisor plugin's guided setup. The connector links Claude to client records and meeting history. Claude stages CRM updates and draft client communications for the advisor's review and approval.